An educator checking who owns a set of workshop materials, and which license governs them, needs two details. The license here is CC BY-NC-SA 4.0, and the 2026 copyright is held by the American Federation of Teachers together with Anthropic. Those terms apply to AI Fluency for pK-12 Train the Trainer, the facilitation course offered on Claude Academy.